**ZDR eligibility of Claude Managed Agents sessions**

Zero data retention (ZDR) does not cover Claude Managed Agents sessions, which are a beta feature under the header `managed-agents-2026-04-01`. One exception exists: self-hosted Managed Agents under Legacy ZDR. A session is a stateful resource, and its transcript persists until you delete it. A session that has finished its task therefore still has a stored transcript.